**Diagnosing a rollback that finds nothing**

Lars supports an internal migration bot written in TypeScript with the Claude Agent SDK. His code overwrites a saved ID with every user message it sees, and rollbacks fail with "No file checkpoint found for this message".

The error comes from file checkpointing, which lets `rewindFiles()` restore files to a checkpoint, meaning a prompt that started a turn. It says no checkpoint data exists for the user message UUID supplied. Three causes are common:

- The original session didn't set `enableFileCheckpointing` (`enable_file_checkpointing` in Python) to true.
- The session wasn't properly completed before the attempt to resume and rewind.
- The UUID belongs to a user message carrying a tool result, which isn't a checkpoint.

Lars's overwriting points to the third cause, because the last ID saved can come from a tool result. Keeping only the first user message UUID avoids that.